Ravi got a review of his change to a GitLab project, but nothing was committed and nothing explained why.

On GitLab, Bitbucket, or Azure DevOps, Claude Code's `/ship` command, which opens a merge request or pull request, can go to the review, commit nothing, and show no `/ship didn't commit or push` message. Ravi then pushes the branch himself. Causes include:

- A Claude Code version before v2.1.348.
- A self-hosted server whose web API Claude Code can't use, or for which he answered **No** or **Not now** to the question about the server.
- A new branch, if the clone has more than one remote or network settings block the host.
- A session with a limited watch, such as one that uses a Claude API key or Amazon Bedrock. A watch is Claude's ongoing work on the request.